**Status of a `server/discover` span**

`server/discover` is a request that the Claude API can send to an MCP server, and like other such messages it gets an OpenTelemetry MCP client span. Its status has a special rule. When the API then connects with `initialize` instead, the `server/discover` span's status is unset. That holds even if the MCP server returned an error for the request, so the span isn't marked `ERROR` in this case.